A QA lead is preparing a training session and needs an example of a build system that reports success while doing less checking than it should.

Anthropic's On-Call Kit has one in its fictional test fixture INC-2001. In this made-up thread, Jordan Lee reports: "my PR deleted a test on purpose and CI still passed — something is silently skipping tests. no alert fired that I can see." The failure is silent because tests are skipped, CI still passes, and nothing alerts.

Priya Shah, the responder, finds the root cause: "skip-filter config over-matched after lint rule change; executed-test count dropped." That is, after a lint rule changed, the skip filter matched more than intended, and the visible evidence was a drop in the number of tests actually executed. Reverting the filter change fixed the problem, and the count recovered.